**How many tools a reminder request needs on the Claude API**

Three to four custom tools, meaning developer-built capabilities that Claude can call, are what it takes for Claude to handle a reminder for "a week from Thursday" through the Claude API. The count follows from the gaps involved: knowing the exact time, calculating a future date, and actually creating the reminder. Claude Academy's reminder project, part of "Building with the Claude API," covers those gaps with one tool apiece, named get the current date time, add duration to date time, and set a reminder.